A 400 error after changing the model of a Claude Managed Agents agent on Amazon Bedrock can come from the form of the identifier. The bare Claude name `claude-sonnet-5-5` is refused. So is `anthropic.claude-sonnet-5-5`, which lacks a geography prefix such as `us.`, `eu.` or `global.`, and so is the ARN of an inference profile. The accepted form is the inference profile ID itself, for example `us.anthropic.claude-sonnet-5-5`. These rules apply to the `model` body parameter of the beta Update Agent endpoint, `POST /anthropic/v1/agents/{agent_id}`.